**I've written the `failed` result to cancel an async tool call. Do I just append it to `messages`?**

Check two things first. On the Claude API, look at whether a response from Claude follows the call's last result in `messages`. If one does, add the `failed` result. If none does, replace that last result, and don't add a second one. When the block you're replacing is a progress update (a late result with status `running`), carry its output into the new result, or that output is lost.

Next, inspect the last response. Any `tool_use` block there without a result must be answered in the same message. A common case is a held wait call, where Claude called `wait` and you haven't replied. Answer it with `A result arrived.`